`anthropic-version` is a request header accepted by the Claude API's Update User endpoint, `POST /v1/organizations/users/{user_id}`, which updates a member's organization role. The header's value is a string, and the endpoint's reference marks it as optional. The example curl request for Update User includes it with the value `2026-10-21`, passed with this flag:

```bash
-H 'anthropic-version: 2026-10-21'
```